**The Equity Research Tear Sheet in the S&P Global plugin**

The S&P Global partner-built plugin in the GitHub repository anthropics/financial-services includes a tear-sheet skill, which produces a short company profile as a Word document using S&P Capital IQ data. The skill's reference file `references/equity-research.md` defines one version of that profile, the Equity Research Tear Sheet. It is a dense snapshot written for buy-side or sell-side analysts who are evaluating an investment. Four subjects get the emphasis: valuation, forward estimates, financial trajectory and analyst consensus. Everything on the page is there to support or challenge an investment thesis.

The default length is 1 page. Equity research tear sheets are conventionally single-page, and the file's reasoning is that "density is the point." A user who requests more space gets 2 pages. The sections are ranked by priority, beginning with Company Header, Business Description, Valuation Snapshot and Consensus Estimates, and when everything must fit on one page the cuts come from the bottom of the ranking.

The Valuation Snapshot is the centerpiece. It is a table with two columns, Trailing and Forward (NTM, or next twelve months), and five rows: P/E, EV/EBITDA, EV/Revenue, P/FCF and Dividend Yield. EV is enterprise value and FCF is free cash flow.

Consensus Estimates follows it and reports what the Street expects. Its table gives Revenue, EPS (normalized) and EBITDA estimates for one fiscal year and the year after. The skill tells Claude to use normalized or adjusted earnings per share where that figure is available, because one-time items can distort GAAP EPS and make it less useful for forward estimates.